A conflicts status of "cleared" entered during intake in Anthropic's litigation-legal plugin reflects what the user reported, because the intake takes that word at face value and captures the surrounding metadata. The clearance itself takes place elsewhere, in the system or judgment that the house practice profile names. Noting the result, status, method and entities checked, without performing the check, is the stated limit of the `/matter-intake` skill in the claude-for-legal GitHub repository.